**Q: My Claude Code mod fails with "the parser stopped." How do I get the line number out of it?**

This reason doesn't give one. After the mod's name and `hooks module did not load:`, Claude Code names the file and gives one of these reasons:

```
code nested too deep to scan (the parser stopped: <message>)
the engine ran out of stack loading the file (code nested too deep): <message>
```

Both mean that code in one file of the hooks module is nested so deeply that Claude Code ran out of stack reading it. Neither gives a line number or says what kind of code is nested. Look through the named file yourself for its most deeply nested part and rewrite that part to nest less. If you installed the mod and didn't write it, ask its author to do that.